**The `@inline` plugin id in Claude Code**

An id ending in `@inline` is how a Claude Code settings file refers to a plugin loaded with `--plugin-dir`. The id is the plugin's manifest name followed by `@inline`, so a plugin whose manifest says `"name": "hello-plugin"` has the id `hello-plugin@inline`. To disable that plugin, add this entry to any settings file:

```json
"enabledPlugins": {"hello-plugin@inline": false}
```